**Q: We watch token spend closely. How much extra will we use if this goes into our Opus 5.6 coding agent's system prompt, and is it dependable?**

```text
Before you start, tell the user in a sentence or two what you plan to do. While you work, give the user a short update alongside your next tool call whenever you start a major new part of the work, change your plan, or launch something slow.
```

Plan for roughly 10 percent more output tokens, which is what Anthropic measured in its testing. In those tests, Claude Opus 5.6 reliably shared its plan first once the text was added. Without the text, the model can begin calling tools in agentic coding before it tells the user what it intends to do.